**The Bio Research Plugin for Claude: An Overview**

Bio Research is a plugin offered in the Claude marketplace for life science researchers. It connects Claude to preclinical research tools and databases, with literature search, genomics analysis and target prioritization named as its main areas. The stated aim is to accelerate early-stage research and development (R&D) in the life sciences.

Two kinds of components make up the plugin. The first is a set of 10 MCP server integrations; MCP stands for Model Context Protocol, and an MCP server links Claude to an outside tool or data source. The second is a set of 6 analysis skills. Bio Research consolidates both sets into a single package.

Much of the plugin's reach lies in finding and reading scientific information. From this one plugin, a researcher can search the biomedical literature through PubMed and through preprint servers, access journal articles, explore drug target databases, and browse clinical trial registries.

The plugin's marketplace listing names five common workflows:

1. Literature review
2. Single-cell analysis
3. Sequencing pipelines
4. Drug discovery research
5. Clinical trial design

These five span reading, data analysis and study planning. Literature review and clinical trial design sit at the two ends of the list, with two kinds of data analysis and drug discovery research between them.